**Forum thread: can a Terraform run switch Claude Tag read-only mode off and on?**

**Question.** We manage Claude Tag with Terraform. An owner wants to enable the claude.ai setting called **API / Terraform read-only mode**. From the name, I assume our applies will start failing. Which Claude Tag API endpoint turns the mode off before a run and back on afterward?

**Accepted answer.** There is no such endpoint, and your runs don't need one.

The label is misleading. The setting restricts people who make manual changes to Claude Tag in claude.ai and Slack. It places no limit on the API or on Terraform, and every Claude Tag API endpoint gives the same response with the mode on as with it off. The mode exists for setups like yours: it makes a pipeline (the scripts or Terraform configuration that call the Claude Tag API) the main source of Claude's settings. I say "main" because the mode has exceptions, so some manual changes still go through.

No endpoint reads the mode or changes it, so automation can't enable it, disable it or even report its state. An organization owner does all three in claude.ai, on the **Advanced** tab of Claude Tag's **Slack** page:

```text
https://claude.ai/admin-settings/claude-tag/channels/slack?scopeTab=advanced
```

**Follow-up.** A partner company wants to copy our setup. Is anything required on their side?

**Reply.** They need to be a Claude Enterprise organization, because the Claude Tag API is available to no one else. Tell them as well that the API, which read-only mode is part of, is in beta under the beta header `experimental-claude-tag-2026-10-21`.